**How did Benchling settle on a model? General leaderboards, or its own testing?**

Benchling evaluated models on domain-specific benchmarks built from real scientific data and workflows, and it chose Claude in Amazon Bedrock after that evaluation. Anthropic's case study on the biotech R&D platform reports that Claude 3.7 Sonnet consistently outperformed other models in three respects: accuracy, flexibility and comprehension of scientific content. The result is the case study's account of Benchling's evaluation and applies to the Claude 3.7 Sonnet version.